### What happens when a stdio MCP server exits

A stdio Model Context Protocol (MCP) server that quits partway through a non-interactive `claude -p` run or an Agent SDK session comes back without your help, because Claude's next call to one of its tools makes Claude Code launch it again. Interactive sessions need a manual step. There, an exit during the session or an unsuccessful first connection leaves the server labeled as failed, and you bring it back by opening `/mcp`, entering the server's menu, and picking **Reconnect**.